A typo in a model name once broke a deployment at a vending-machine operator, so the developer of its restocking-route agent now validates settings at startup. The check needs an accurate allowlist for the Fable, Mythos, and Haiku families that the team is evaluating.

Claude Managed Agents, in beta on the Claude API and Claude Platform on AWS, supports three Fable models, four Mythos models, and two Haiku models. This Python set holds their exact identifiers:

```python
SUPPORTED = {
    "claude-fable-5-2",
    "claude-fable-5-1",
    "claude-fable-5",
    "claude-mythos-5-2",
    "claude-mythos-5-1",
    "claude-mythos-5",
    "claude-mythos-preview",
    "claude-haiku-5-5",
    "claude-haiku-4-5-20251001",
}
```

Two entries break the pattern: `claude-mythos-preview` has no version number, and `claude-haiku-4-5-20251001` ends in a date. Managed Agents also supports a number of Opus and Sonnet models, so this set covers only the three families under evaluation.